Finishing the setup steps for a new install isn't enough to start dismantling the old one on a Claude Enterprise MCP tunnel. During a certificate option change, three jobs wait on a single result: moving added hosts, removing the first install (unless early removal already took it off), and restoring hosts that you removed. The result they wait for is a pass by the second install on the setup page's tool call test.